**New to this. What do I run to stop the MCP tunnel on a Docker Compose host we're retiring, and is there anything I might overlook?**

In the deployment directory of the departing Claude Enterprise MCP tunnel install, stop the tunnel client and remove the containers:

```bash
docker compose stop tunnel-client && docker compose down
```

Two things remain. Take any daily renewal of this install out of the host's schedule. Also run `docker compose ls -a`, and if it lists other projects from the same directory, repeat the stop command for each one with `-p <name>` after both uses of `docker compose`:

```bash
docker compose -p <name> stop tunnel-client && docker compose -p <name> down
```